**A coworker quoted 4,590 tokens for the computer toolset and I had 4,520 in my notes. Who's right?**

Both of you, for different models. The default `computer_toolset_20260801` definition adds about 4,590 input tokens to a request on Claude Sonnet 5 and about 4,520 on the other models that support it. Each number assumes the default set of member tools. Turning off the `zoom` member, which lets Claude inspect a screen region at full resolution, removes about 410 of those tokens. You do that through `configs` on the `tools` entry:

```json
{
  "type": "computer_toolset_20260801",
  "configs": {
    "zoom": { "enabled": false }
  }
}
```

All three values are approximate; the response `usage` gives the exact count for a given request.